A platform administrator is turning an existing repository into a Claude Code plugin. Hooks and monitors already live in `config/`, output styles in `styles/`, and further skills in `extra-skills/`. She would rather not rearrange the folders.

The manifest, `.claude-plugin/plugin.json`, lets component keys point at paths inside the plugin:

```json
{
  "name": "deploy-tools",
  "skills": ["./extra-skills/"],
  "agents": ["./agents/reviewer.md"],
  "hooks": "./config/extra-hooks.json",
  "lspServers": "./.lsp.json",
  "outputStyles": "./styles/",
  "experimental": {
    "themes": "./themes/",
    "monitors": "./config/monitors.json"
  }
}
```

In this example `skills` and `agents` take arrays, while `hooks`, `lspServers` and `outputStyles` take a single string. Themes and monitors are nested under `experimental`. One condition applies: validation passes only if each referenced path exists in the plugin directory. If she lists `./themes/` before creating it, `claude plugin validate` reports `Validation failed`, and Claude Code reports the same problem on loading the plugin.